**The Claude Console app for Claude Models on Google Cloud (Anthropic managed) already shows up in our Google Admin console. Do I still go through Configure new app?**

No, take the shortcut that matches where it appears. Both start at **Security > Access and data control > API controls**.

- **Listed under Configured apps:** click **Manage App Access**, point to the app, and click **Change access**.
- **Someone requested access:** click **Apps pending review**, point to the app, and click **Configure access**.

From there you make the same two choices as for a new app. **Scope** is either the organizational units of people with `roles/claude.admin` or the top unit for everyone. **Access to Google data** is **Specific Google data**, **Limited** or **Trusted**.